A Zoom Video SDK app running headless in Docker or WSL can get audio devices in either of two ways, according to the video-sdk/linux skill of the partner-built Zoom plugin. It can use the interfaces `IZoomVideoSDKVirtualAudioSpeaker` and `IZoomVideoSDKVirtualAudioMic`. Or the system can provide virtual devices named `virtual_speaker` (a null sink) and `virtual_mic` (a null source), together with a `~/.config/zoomus.conf` file. Those devices are created with PulseAudio.

```bash
# Install PulseAudio
sudo apt install -y pulseaudio
pulseaudio --start

# Create virtual devices
pactl load-module module-null-sink sink_name=virtual_speaker
pactl load-module module-null-source source_name=virtual_mic

# Configure
mkdir -p ~/.config
cat > ~/.config/zoomus.conf << EOF
[General]
system.audio.type=default
EOF
```